An unwelcome surprise greeted the team behind a warranty-email responder on the Claude API. They set out to make it faster, ran the current setup on their eval, and found that it scores below the quality bar they had agreed on.

A measured latency search, which weighs many latency changes against a baseline (normally the current setup), covers this case. When the baseline fails the bar, the first job changes: the team looks for a configuration, a combination of model, effort and thinking, that clears the bar. That configuration serves as the baseline from then on.

Since every pass runs its candidates interleaved with the baseline over the same tasks, the later speed-ups are compared with the new, passing configuration. The handling of a failing baseline is settled together with the decision rules.